An open-source maintainer running the long-horizon coding agent demo notices something odd: the agent does its work, yet the job that watches her issues has no way to tell when a session has gone stale.

`LEARNINGS.md` in the archived `anthropics/riv2025-long-horizon-coding-agent-demo` repository traces this to AWS SSM parameters, where the agent stores its session state. The CDK-generated policies included no `ssm:PutParameter` permission, so the function `store_session_state_ssm()` in `bedrock_entrypoint.py` silently failed. The parameters `/claude-code/session-id` and `/claude-code/current-issue` were never written.

According to the file, this does not break the agent. It does eliminate the health-check signal that the issue-poller uses to detect stale sessions. The documented fix is an inline IAM policy granting SSM access to parameters under `claude-code/`.